Deshawn builds a travel search tool on the Model Context Protocol (MCP). One call finds flights, but he wants a brief summary for the model, full records for a booking script, display data for an interactive view, and a friendly sentence for the traveller. He currently crams everything into one response and hopes each reader ignores the rest.

The MCP Core Primitives Working Group names this the "tool result audience" problem. The fields `content` and `structuredContent` encode a result's format, but they leave its destination open. Four audiences can each need different data from the same call: the model, programmatic code, an MCP App view, and the user. The group's work covers keeping audience distinct from format in the result contract. In the charter of 2026-11-11, this item's status, target date and champion were all still to be confirmed.